**Q: Defining a data model for Claude's `web_search_tool_result` block. Can I type `content` as an array and be done?**

No, because `content` takes two different JSON types in the Claude API's web search tool response, covering three outcomes:

- A list of `web_search_result` blocks means the search found matches.
- An empty list means the search ran successfully and matched nothing. This is not an error.
- A single object with `"type": "web_search_tool_result_error"` and an `error_code` means the search failed.

Model the field as either a list or an error object. In Python, with the block parsed from the response JSON into a dict:

```python
content = block["content"]
if isinstance(content, list):
    outcome = "matches" if content else "no matches"
else:
    outcome = content["error_code"]
```